**Public DNS resolution check for Claude connectors**

The public DNS resolution check is the first step of the diagnostic checklist for a Model Context Protocol (MCP) server used as a Claude connector. Run this command from a network outside your own, substituting your server's hostname:

```bash
dig +short your-server.example.com
```

The check passes when the output is a globally routable address. It matters because claude.ai connectors run on Anthropic's infrastructure, and Claude rejects the connection if any address the hostname resolves to isn't globally routable.